**Q: Must every step of a multi-tool sequence pass through Claude's context? I only care about the final filtered list.**

It doesn't have to. Programmatic tool calling on the Claude API runs the chain of calls from code. The intermediate results stay in that code, and only the filtered result enters the model's context. It fits your case, a chain whose intermediate outputs don't matter. If Claude needs to read those outputs, this condition isn't met.

The feature's documentation reports 24% fewer input tokens on agentic search benchmarks, together with a higher score. Treat the number as directional, since it comes from those benchmarks, and measure your own workload against an eval before counting on it.